**One enormous conversation has my code stuck in a cycle: rebuild the Claude message thread, continue, `thread_not_found`, rebuild again. How do I break out?**

Stop using a thread for that conversation. With message threads (beta on the Claude Messages API), the normal response to `thread_not_found` is a replay, meaning a new create request with the full history. When the very next continue request fails with `thread_not_found` again, the API may be unable to store that conversation, and a very large one is an example of when this happens.

Send it as an ordinary `POST /v1/messages` request instead: leave out the `thread` field and include the whole conversation from your own copy. Add that branch to your error handler so that a failure straight after a replay falls back rather than loops.